A venture investor studying industry-specific AI startups wants to understand what such a company works on once the underlying models get good enough to handle the basics.

Rogo's history gives one account. Strib Walker, Head of Product at the finance AI platform, told Anthropic that the early work was proving that frontier models could do serious finance work at all. As the underlying models matured, he said, Rogo's focus "moved up the stack" to three things: orchestrating multiple models, building deeper firm-specific intelligence, and turning point capabilities into end-to-end agentic workflows, meaning multi-step assignments carried from start to finish. According to Walker, that trajectory led to Felix, Rogo's agent orchestrator for end-to-end financial workflows, and to the deeper integration of Claude into the Rogo platform.